For legal research grounded in U.S. primary law, the Claude marketplace offers a plugin whose connector supplies Claude with research tools for cases, statutes and regulations. That plugin is Descrybe Legal Engine, and the component that provides the tools is called the Descrybe Connector. The marketplace page sums up its purpose in one line: "Ground your work in clean, structured U.S. primary law."